**Anything go under the status table in a Claude eval hill-climb, or does it end at the last row?**

One more line follows it. In the `/claude-api hillclimb` loop, the per-round status table is followed by a statement of the best round so far and the next thing to try. An illustrative version:

```
Best so far: round 1 (test 0.70). Next: combine round-1 rule with `effort=medium` and re-check latency.
```

In that example, round 1 added a when-to-search rule and holds the highest test score, 0.70. Round 2 tried `effort=medium` and scored 0.68 while running faster and cheaper. The proposed next step joins the two changes and checks latency again. The best round is identified by its test score, not its train score.